**`custom_id` or `customID` when building a PHP batch?**

*A teammate's code uses `custom_id` for Claude Message Batch entries and mine uses `customID`. I assumed only the camelCase one works in PHP. Who needs to change?*

Neither of you. The Claude API PHP SDK accepts both `customID` and `custom_id` as the key for a request's identifier when you create a Message Batch. These two entries are both valid:

```php
$batch = $client->messages->batches->create(requests: [
    ['customID' => 'req-1', 'params' => [...]],
    ['custom_id' => 'req-2', 'params' => [...]],
]);
```

That choice applies to the array key you write on creation. When you read results, the property is named `customID`, as in `$entry->customID`. Avoid a third spelling, `customId`, which leaves the request with no `custom_id`.